Sensitive information should not be requested through MCP elicitation, the on-demand request for user input, and the ability to pre-fill fields did not relax that guidance. A server author who sets a `default` on a string, number or enum field is still covered by the same advice as before. Beyond that standing guidance, default values were judged to introduce no new security concerns. This assessment came from SEP-1034, the Model Context Protocol proposal created on 2025-07-22 that reached Final status. The current specification, not the SEP, reflects anything changed since finalization.